**Q: For the Chat SDK × Claude Managed Agents quickstart, I want briefs graded before they go out and an outside data source wired in. I figure grading means adding a rubric to the normal `user.message`. Correct?**

No, grading uses a different event. The quickstart's CLAUDE.md lists outcomes as an extension that rubric-grades each brief before it sends, and for that you send a `user.define_outcome` event instead of `user.message`.

For outside data, the suggested extension is MCP tools, which wire in an external data MCP server. The setup is split across three places: `mcp_servers` plus `mcp_toolset` go on the agent, the credentials go in a vault, and `vault_ids` goes on the session.